Before launch, a podcast hosting company times its new chapter-marker generator, which sends a transcript to Claude Fable 5.2 and gets back JSON titles. One measurement stands far above the others: the very first run with the new format. The engineer suspects a network fault.

The likelier cause is grammar compilation. The generator uses structured outputs, the Claude API feature that takes a JSON schema for the response. On Claude 5.5 and earlier models, a group that includes Claude Fable 5.2, the API compiles each schema into a grammar, and the first request with a specific schema carries additional latency while that happens. The compiled grammar is then cached for 24 hours from last use, so subsequent requests are much faster.

The engineer should report the first request separately from the rest, and expect the extra delay again after changing the schema's structure.